**Connectors API paths use both `{connector_id}` and `{directory_connector_id}`. Same value? And do I need another lookup to get members' emails?**

They come from different fields. In the Admin API's Connectors API (beta for Claude Enterprise, unavailable with HIPAA readiness enabled), `{connector_id}` takes a connector's `id` and appears in paths such as `GET /v1/organizations/connectors/{connector_id}`. `{directory_connector_id}` takes the `directory_connector.id` found on a connector request or a request block, and appears under `/v1/organizations/connector_requests` and `/v1/organizations/connector_request_blocks`.

No additional lookup is needed for contact details. Any entry that names a member includes that person's user ID, name, and email address. Remember to send `anthropic-beta: ce-connectors-2026-09-16` with each request.